**Q: Which Bird plugin tools deal with audiences?**

The tools listed for the Bird plugin in the Claude marketplace include nine whose names start with `audiences_`. Five act on audiences themselves:

```
audiences_create
audiences_get
audiences_list
audiences_update
audiences_delete
```

Four concern the contacts within an audience:

```
audiences_add_contacts
audiences_list_contacts
audiences_remove_contact
audiences_remove_contacts
```

Removal appears under two separate names, the singular `audiences_remove_contact` and the plural `audiences_remove_contacts`. Bird says the plugin's tools are generated from its live API, so the list your client shows is the current one and grows as Bird does.